**Delegating at the level of a team**

Steering a whole team's worth of work, instead of directing one task and then the next, becomes possible when Claude is present in several channels and has several tasks running simultaneously. Work that once depended on someone prompting again and again can then proceed independently. Claude Tag is the product in which Claude operates this way across channels.